**Q: HealthEx didn't list my dermatology clinic when I was connecting my records to Claude. Can I include it myself?**

Yes. After you review the health systems where records were found automatically, the HealthEx connector setup offers an Add a Provider option. Search for the name of the clinic or health system where you received care. The locations nearest to you show up at the top of the results. Select the right one and log in to its portal. Each provider you add needs its own login step, and you can repeat the process for as many providers as it takes to build a complete set of health records for Claude to draw on.